**What exactly do I store between scheduled runs?**

*First time using cursors. For the Claude Compliance API Activity Feed, what value gets saved, and where does it go next time?*

Save `first_id` from the final response of a run, meaning the one where `has_more` is `false`. On the next run, send it unchanged as `before_id` to get activities newer than that point:

```bash
curl --fail-with-body -sS -G \
  "https://api.anthropic.com/v1/compliance/activities" \
  -H "x-api-key: $ANTHROPIC_COMPLIANCE_ACCESS_KEY" \
  -H "anthropic-version: 2026-10-21" \
  --data-urlencode "limit=5000" \
  --data-urlencode "before_id=activity_01DeFgHjKmNpQrStUvWxYzAb"
```

Replace the sample ID with your saved one. A `limit` of 5,000 is the maximum page size, and the key needs the `read:compliance_activities` scope. Cursors are opaque strings that you must not parse. They survive key rotation, so a new key works with the saved value.